"Do agents dream of data models" is the title, as given in its page address on claude.com, of a Code with Claude session. Its subject is the dreaming infrastructure at Hex. According to the session description, this infrastructure takes the interactions that end users have with agents and transforms them into data context that is trusted, governed and validated by the data team.